**Four places message threads run**

Message threads are offered on four platforms: the Claude API, Claude Platform on AWS, Claude Models on Google Cloud (Anthropic managed), and Microsoft Foundry. On each one the status is beta and the route is the Messages API. A thread is a conversation that the server holds for a short time, so that after the first request a client sends the new messages and the previous response's `id` rather than the full history. Requests that use it need the beta header `message-threads-2026-08-12`.